**Q: I remember MCP servers being able to send requests back to the client. Where do I route the client's response to those in my transport code?**

That memory comes from earlier revisions, which did let servers initiate JSON-RPC requests. In revision 2026-07-28 of the Model Context Protocol (MCP), there is nothing to route: servers do not initiate JSON-RPC requests, and clients do not send JSON-RPC responses. A transport binding, the layer that frames and delivers messages, MUST handle two directions. Requests and notifications sent by the client go to the server. Responses and notifications sent by the server go to the client. No other message direction exists in this revision. You would only meet server-initiated requests when falling back to interoperate with a counterpart on an earlier revision.